Python proficiency, a basic ability to handle JSON data, and an AWS account that has Bedrock access are the three things to have ready before starting one particular Claude Academy course. The bar differs by skill: Python calls for proficiency, while JSON calls only for basic knowledge. These are the prerequisites of "Claude with Amazon Bedrock", the course on integrating and deploying Claude through Amazon Bedrock.